**`workspaces.rateLimits.list` and `workspaces.rateLimits.update` (Anthropic TypeScript SDK, beta)**

`client.beta.organization.workspaces.rateLimits` is the beta resource in the Anthropic TypeScript SDK for the rate limits of a workspace. `list` takes the workspace ID first, sends GET `/v1/organizations/workspaces/{workspace_id}/rate_limits` and returns `BetaWorkspaceRateLimitsPageCursor`. `update` changes one limit with POST `/v1/organizations/workspaces/{workspace_id}/rate_limits/{rate_limit_id}` and returns `BetaWorkspaceRateLimit`. The first argument of `update` is the rate limit ID, not the workspace ID.

```ts
client.beta.organization.workspaces.rateLimits.list(workspaceID, { ...params })
client.beta.organization.workspaces.rateLimits.update(rateLimitID, { ...params })
```